`expires_at`, returned with every user profile enrollment link in the Claude API, is the cutoff for using that link, and it falls about an hour after creation. That short window decides when to generate the link. Do it at the moment the end customer asks, for example when they click a button in your product. Avoid creating it in advance and emailing it, since they might read the message later.